The `async_tools` field, which lets a Claude Managed Agents agent keep working while tool calls run, is accepted by scheduled deployments on both create and update. Each run's session copies the deployment's value, so a change applies from the next run. Sessions differ here, because a session takes the field only at creation.